The `context-1m-2025-08-07` header enabled the 1M token context window beta. Anthropic retired that beta for Claude Sonnet 4.5 and Claude Sonnet 4 on April 30, 2026. The header has had no effect on those two models since then, and requests exceeding the standard 200k-token context window return an error. To use the 1M context window, migrate to Claude Sonnet 4.6 or Claude Opus 4.6, which include it at standard pricing with no beta header required.